**Q: Our eval harness catches any exception and records the trial as a fail. Simple and conservative. Anything wrong with that?**

Yes: it contaminates the headline number. The audit checklist in Anthropic's eval-audit-and-sweep skill warns against silently scoring infrastructure failures as 0, or as "pass", and mixing them with genuine model answers. Those failures include timeouts, out-of-memory kills, API or rate-limit errors, errors parsing the model's output, responses truncated by the output-token cap, tools that threw exceptions, sandbox crashes and a grader that failed to run. Give the result schema a separate status or error field, distinct from `passed=False`. Infra failures can then be filtered, counted and retried on their own, and the pass rate reflects only trials where the model produced a scorable answer.